Mei handles social accounts for a community theater. Opening week means a multi-photo post, a rehearsal clip, announcements on three other networks, and a comment thread where ticket questions are mixed with spam.

The listing for the Windsor.ai plugin in the Claude marketplace covers this work in two tiers. On Instagram, the plugin can publish image, carousel, video and story posts, and it can reply to, hide or delete comments. On Facebook Pages, LinkedIn Pages and Threads, the listed change is publishing posts.

Mei could publish the carousel and the video to Instagram, answer the ticket questions, hide or delete the spam, and send the announcement to the other three networks. Comment handling is named only for Instagram. Per the listing, she is asked by Claude to confirm every change before it runs, which includes a deleted comment.